The head of accounting at a market-making firm has wallets with enormous transaction volumes. He asks Claude which entries could be bundled, adds that he thinks of the activity by counterparty, and wonders whether Claude must pull every record. It doesn't. He is asking for TRES Finance rollup rules, which consolidate repetitive sub-transactions into one entry per day or month, and the tres-rollup-rules skill in the TRES Finance plugin for Claude Code sets three working rules for discovering them.

Claude keeps its context small by using aggregations and never fetching full result sets. It runs discovery queries in parallel where possible. It also incorporates the user's clustering guidance when choosing dimensions, so his remark about counterparties shapes how the candidates are grouped. Counterparties are among the optional filters that can narrow a rule beyond wallet, asset key, platform and direction.